An on-call engineer wants a link posted for reviewers each morning when the overnight plugin refresh has proposed changes. On quiet nights he wants no message at all.

The refresh is done by the `bump-plugin-shas` action from `anthropics/claude-plugins-community`. It updates stale pinned SHAs in `marketplace.json`, commits all passing bumps to the branch named by `pr-branch` (default `bump/plugin-shas`), pushes, and opens or updates a single pull request.

The output he needs is `pr-url`. It holds the URL of the bump pull request, and it is empty if there was nothing to bump. That gives him both the link and the condition in one value: his notification step checks whether `pr-url` is empty, posts the URL when it has content, and does nothing otherwise. Reviewers who follow the link find that the pull request body points back to the workflow run as validation evidence.